Burned once by a framework whose major release forced a rewrite, the lead developer of a car-wash loyalty messenger proposes wrapping every Claude call in a home-made adapter layer before touching the client version, so the coming redesign can be absorbed in one place.

No redesign is coming. Version 1.x of `anthropic`, the Python SDK for the Claude API, was made on purpose to be a small step from the last 0.x release. It restructured no method and demands no new pattern, which leaves the adapter with no reshaped calls to translate.

What 1.x did do is narrower. It removed surface that had long been deprecated, moved the HTTP layer from `httpx` to its maintained fork `httpx2`, and set the minimum Python version at 3.10. The team's effort goes into finding uses of removed pieces, such as the Text Completions call `completions.create`, and fixing those lines.